A front-end developer is building a dashboard that shows colleagues whether their zipped plugin collections are ready for claude.ai. To lay out the screen, she needs the shape of the result.

Validate Plugin Marketplace Archive (`POST /v1/organizations/plugin_marketplaces/validate_archive` in the Claude API) answers a 200 with a JSON report of nine fields:

- `type`, always `"plugin_marketplace_validation_report"`
- `valid`, the verdict
- `total_plugin_count`, how many plugins `marketplace.json` declares
- `manifest_error` and `manifest_error_code`, set when nothing could be validated
- `plugin_errors`, the plugins a synchronization would skip
- `plugin_warnings`, the plugins that have warnings
- `commit_sha`, taken unverified from the archive's comment, else null
- `ref`, null for an uploaded archive

The report is not a stored object and cannot be retrieved afterwards, so her dashboard saves its own copy. The endpoint is for Claude Enterprise organizations only, not Claude Platform (Claude Console) organizations or those with HIPAA readiness enabled.